`client.beta.files.upload({ file })` creates the original file that a Claude Managed Agents session can later mount. That original is not garbage-collected with the session, since only the session-scoped copy made at session creation is. It remains until you remove it by its own ID. In the TypeScript SDK:

```ts
const uploaded = await client.beta.files.upload({ file })
// mount uploaded.id in a session's resources
// when the original is no longer needed:
await client.beta.files.delete(uploaded.id)
```